"80% of components documented beats 100% of 10 components" is the reasoning behind the advice to put coverage ahead of perfection. Two other tips accompany it: write documentation while designing a component, when doing so is easier, and run an audit first to learn where things stand before choosing a direction. All three come from the design-system skill in the Design plugin of Anthropic's knowledge-work-plugins repository.